The `--web` flag of `ant beta:sessions connect` (ant CLI 1.32.0 or later) serves the Claude Console's session viewer from a local server on `127.0.0.1`, prints the URL, and opens it in your browser. There you can message the Claude Managed Agents session, interrupt the agent, and allow or deny tool calls. Adding `--no-browser` skips opening the browser. The server runs until you press Ctrl+C.

```bash
ant beta:sessions connect sesn_011CZkZAtmR3yMPDzynEDxu7 --web
```